To put an import statement at the very top of a file, Claude gives the line number `0`, which stands for the beginning of the file. Any other number places the new text after that line, so `3` adds it following line 3. In the Claude API's text editor tool (`text_editor_20250728`), this operation is the `insert` command, the number is `insert_line`, and the added text is `insert_text`:

```json
{"command": "insert", "path": "util.py", "insert_line": 0, "insert_text": "import os\n"}
```